Claude Mythos 5 shares its underlying model with Claude Fable 5. Their specifications and prices match, so the Mythos 5 figures (a 1M-token context window, 128K max output, $10 per million input tokens and $50 per million output tokens) describe Fable 5 as well. What sets the Mythos name apart is its audience and purpose: it is offered for defensive cybersecurity work, only to organizations verified through Anthropic's verification programs.